**Q: I've got the basics of my MCP server working. Is there a guide to the other protocol features, the ones beyond the core pieces?**

Yes. The `mcp-server-dev` plugin in the GitHub repository anthropics/claude-plugins-official includes a skill called `build-mcp-server`, and that skill ships a reference file named `server-capabilities.md`. It covers MCP server features beyond the three core primitives:

- `instructions`, a string placed in Claude's system prompt
- sampling, which delegates LLM calls to the host
- roots, for querying workspace boundaries
- logging
- progress notifications for long-running tools
- cancellation
- completion, which is autocomplete for arguments

The file describes most of these as optional and a few as "near-free wins." It also includes a table showing which features need client support and what to fall back on when that support is missing.